A bedtime-story app has two features. One produces a short title in a single reply, and the other should show the story on screen while Claude is still writing it. The developer builds the HTTP requests by hand and has only one URL configured.

Claude Models on Google Cloud (Google managed) uses the end of the Agent Platform endpoint URL to separate these cases:

| Request | URL ends in |
| :--- | :--- |
| Regular | `:rawPredict` |
| Streaming | `:streamRawPredict` |

The title feature therefore posts to the URL ending in `:rawPredict`, and the story feature, which streams, uses `:streamRawPredict` instead. In both cases the endpoint URL also names the model, so a cURL request leaves `model` out of the body and passes `anthropic_version` inside the body.